A desktop support engineer is asked to remove a discontinued research program from a department's Windows PCs, and her draft script uses the most thorough removal option she can find. For the standalone Claude Science app, that choice matters. An ordinary uninstall keeps the user's work in the app's data folder, which is `.claude-science` in the home folder unless another location was chosen. On Windows, uninstalling with `--purge` permanently deletes the work, so she should leave that flag out.

After an ordinary uninstall, researchers can't reinstall the app, because it is no longer available to download. They don't need it: they can still add their projects to Claude at claude.ai/move-claude-science from that computer. She also should not delete the data folder, which may have the only copy of the work.